**Q: I'm writing type definitions for the Claude Managed Agents agent object by hand. Which fields are objects rather than strings or arrays, and what are they for?**

Two optional fields are typed as objects. `multiagent` covers subagents, dynamic workflows and the advisor. `metadata` stores arbitrary key-value pairs of your choosing:

```json
{
  "name": "Release notes writer",
  "model": "claude-opus-5-6",
  "metadata": {"project": "changelog"}
}
```

Both sit at the top level of the agent, since the API is flat and has no `agent:{}` wrapper, and you can leave out either one.

Your types also need a union for the required `model` field, which is either a string or an object. Among the rest, `name`, `system` and `description` are strings, and `tools`, `mcp_servers` and `skills` are arrays.